**Accepted values for `roles[]` in List Users (Claude API)**

The `roles[]` query parameter filters the members returned by List Users, the Claude API endpoint `GET /v1/organizations/users`, and the values it accepts depend on the type of organization. Console and API organizations accept `user`, `developer`, `billing`, `admin` and `claude_code_user`. Claude Enterprise organizations accept `user`, `owner`, `primary_owner`, `membership_admin` and `managed`. The value `user` is the only one that appears in both sets.